A developer auditing how an integration handles tools on Claude Fable 5.2 has good reason to be thorough, since preserved thinking on that model records the `tools` set in each `thinking` block's `signature`. Such an audit touches more than one Claude Platform feature. Mid-conversation tool changes are one, and tool search is another. The identifier that goes with tool search is `defer_loading`.